**Can I tell my manager that read-only mode locks what Claude can reach?** *Short version needed. We use Claude Tag.*

No, that would overstate it. Claude gets access to things such as repositories through Claude Tag Bundles, and Claude Tag read-only mode treats Bundle changes in two ways. A person attaching or detaching a Bundle is refused. Some other Bundle changes are allowed, including editing what a Bundle holds, so people can still widen Claude's access while the mode is on.

An accurate summary for your manager: the mode makes claude.ai and Slack refuse most manual changes to Claude Tag but is not a complete lock on access. It accompanies the Claude Tag API, which is in beta for Claude Enterprise organizations only.